Where an agent runs determines whether its computer use setup needs rework for Claude Fable 5.2 or Claude Mythos 5.2. On the Claude API, or any platform other than Amazon Bedrock, both models answer the earlier `computer_20251124` tool with a 400 error, even though Claude Opus 5 takes that tool with its beta header. An agent outside Amazon Bedrock needs its loop revised to handle a toolset, and its requests need to declare `computer_toolset_20260801`.